Devi runs a service that assembles a different set of helper agents for each customer request. Her workaround is to write agent definition files to disk before every run and delete them afterward, which is clumsy inside short-lived containers.

The `agents` option in the Claude Agent SDK for TypeScript removes that step. Version 0.1.0 added it so that subagents, the helper agents that a main agent can start, can be defined inline in code. Agents can then be created dynamically with no filesystem dependency. The same release stopped loading subagents from the filesystem automatically.

Devi builds her definitions at request time and passes them through `agents`. If she also wants to configure skills or a maximum number of turns per helper, she needs version 0.2.10 or later, which added the `skills` and `maxTurns` configuration options to custom agent definitions.